To tidy up naming, an orchestra's program-notes writer is getting a replacement Amazon S3 bucket. The migration ticket ends with "revoke access to the old one the same day."

That last line should change. With customer-owned storage in Enterprise Frontier Safeguards (EFS, in beta), moving a workspace to a different bucket, or off EFS, doesn't take effect right away. After a move between two Amazon S3 buckets made in one save or one request, new Sealed Safety Data can keep going to the old bucket for a while. Such a move doesn't by itself send new data to Anthropic-managed storage. Keep the old bucket and Anthropic's access to it. In the Admin API, send the attach request with the new bucket's ID and don't detach the old bucket first, since detaching first can send new Sealed Safety Data to Anthropic-managed storage.